Remove, code, decision model, LLM, agent or person: each step gets sorted into one of these six categories when the FDE App plugin plans a change, its Claude marketplace listing says. The same component ranks a company's pains around the one constraint, drafts a Roadmap and converts candidates into Projects once they are approved. FDE App calls it "plan".